Computer use and browser use are Anthropic-defined client toolsets in the Claude Messages API. A single entry in `tools` declares a fixed set of member tools, Anthropic defines their names, descriptions and input schemas, and your application runs every call. The entry takes no `name`, since the dated `type` fixes the member names, and new members arrive only with a new dated `type`. Three fields are optional: `configs`, `cache_control` (on the entry only) and `allowed_callers`, which accepts only `["direct"]`.